A link returned by one of your application's custom tools does not become fetchable right away when Claude reached that tool through a script. In Claude Managed Agents (beta), Claude must see that the script finished and afterward write out the complete URL, in either a message or a subsequent script, before `web_fetch` can treat it as eligible. Results flagged `is_error: true` are excluded. The link can qualify even when the tool only echoed input that a script assembled. This two-step condition applies in sessions with async tools, where scripts make the custom tool calls.